Six trigger phrases are attached to the Electron skill of the partner-built Zoom plugin in Anthropic's knowledge-work-plugins repository: "electron meeting sdk", "zoom meeting sdk electron", "embed zoom in electron", "electron zoom bot", "zoom node addon" and "zoom raw data electron". The skill that lists them is not user-invocable, as the metadata at the head of its SKILL.md shows together with its name, `zoom-meeting-sdk-electron`:

```yaml
name: zoom-meeting-sdk-electron
user-invocable: false
```